**Q: My self-hosted worker host already meets the listed requirements and runs sessions fine. So I can attach memory stores with no further setup, right?**

Don't assume so. In Claude Managed Agents (beta), memory stores add their own requirements to a self-hosted worker host. The base list covers only the worker itself: Linux or macOS, Bash at exactly `/bin/bash`, and, for the TypeScript SDK worker, Node.js 22 or later with `unzip` and `tar` on the `PATH`. Check the memory store requirements separately.

The worker keeps a local copy of each attached store under `/mnt/memory/<store>/`, one directory per store. If your host is a Mac, there is an explicit extra step: the macOS host has to be prepared before memory stores can be used on it.